# Four failure outcomes for MCP event webhooks, compared

SEP-3415, the MCP Events Extension (created 2026-10-05, status Final), separates failures that end one delivery from failures that affect a whole webhook subscription.

**Refused.** The receiver turns down a delivery on purpose, perhaps because it recognizes the event as stale or has already handled it, and responds `410 Gone`. The MCP server MUST NOT retry that delivery, the same treatment that `413` gets. The subscription carries on unchanged.

**Abandoned.** The server runs out of retries for one event. Retrying is meant to be bounded: servers SHOULD cap the attempt count and the elapsed time, for example at 3 to 5 attempts over no more than 10 to 15 minutes, and SHOULD NOT continue indefinitely. The event then counts as abandoned for the watermark, which is the payload `cursor` marking the point up to which all events were acknowledged or given up on. If the upstream system is durable, cursor replay can recover the event.

**Suspended.** Delivery for the whole subscription is paused, shown as `deliveryStatus.active: false`. The retry window's clock stops during this time, so suspension does not use up the window. When the client refreshes successfully with `events/subscribe`, `active` returns to `true` and pending events are retried again.

**Ended.** A suspended subscription whose client never refreshes lapses at its TTL. A subscription granted with no expiry lacks that cleanup, so the server MAY remove it after sustained delivery failure and SHOULD attempt to send this control envelope when it does:

```
{"type":"terminated","error":{"code":...,"message":...,"data":...}}
```

The first two outcomes concern a single event. The last two concern the subscription, and of those only suspension leaves it in place on the server.